Nadia is building the dialog where a teammate approves scripts that an agent wants to run. She prints the input with plain `JSON.stringify`, then realizes a zero-width character would be invisible on screen.

In the browser toolset (`browser_toolset_20260801`, beta, Anthropic TypeScript SDK), the `confirm` callback should show the approver `ctx.member`, the page and `ctx.input` with every invisible character escaped, in `ctx.tabURL` as well. The model may be relaying page content, and what the approver reads must be what runs. `JSON.stringify` leaves non-ASCII characters as they are, so she escapes all of them:

```ts
const escape = (ch: string) => `\\u{${ch.codePointAt(0)!.toString(16)}}`;
const shown = (value: unknown) => JSON.stringify(value, null, 2).replace(/[^\n -~]/gu, escape);
const page = ctx.tabURL ? shown(ctx.tabURL) : 'an unknown page';
return askUser(`Allow ${ctx.member} on ${page}?\n${shown(ctx.input)}`);
```

`askUser` is her own function for asking a person.